A developer might allow an agent to delegate only to a listed set of agents, and yet leave it to the agent to judge at which point in a task to call them. That division is how multiagent orchestration works in the Claude Managed Agents beta. Availability is the developer's decision, covering subagent delegation, dynamic workflows and advisor consultation, plus an optional restriction to listed agents. The moment of use is the agent's decision.